An assistant message is what AWS Bedrock (Amazon Bedrock) sends back in reply to a request for Claude. It contains the response that the chosen model, the one named by the request's model ID, has generated. If the user message was "Define quantum computing", the assistant message holds the model's generated explanation, and it returns to the application's server, which made the request.